**Q: Our Helm install of the Claude Enterprise MCP tunnel is called `tools-tunnel`. Is `mcp-tunnel` in the `kubectl` commands a fixed value?**

It isn't fixed. Those commands assume the install name `mcp-tunnel`, and an install with a different name puts its own name there. For `tools-tunnel`, deleting the stored setup token's Secret becomes the following (this doesn't revoke the token, which an Owner must do):

```bash
kubectl -n tools-tunnel delete secret tunnel-setup
```

The forward proxy check changes the same way. List the pods, then run the tunnel client's `doctor` command on each, replacing `<pod>`:

```bash
kubectl -n tools-tunnel get pods -l app.kubernetes.io/component=gateway
kubectl -n tools-tunnel exec <pod> -c tunnel-client -- \
  /tunnel-client doctor --config /etc/tunnel-client/config/tunnel-client-config.yaml
```